**How to start using the mgdb plugin**

mgdb (metagenomic database) is a Claude marketplace plugin through which Claude can read, but not modify, a database of proteins from genomes and metagenomes in public sequence archives. These steps cover getting access.

**Step 1. Check your plan.** You sign in to mgdb with your Claude account. The account needs to be on a Free, Pro, Max, Ultra, Team or Enterprise plan.

**Step 2. Check that your account type is accepted.** mgdb refuses sign-ins from Claude Console accounts, from K-12 schools and from Claude for Teachers accounts. It also refuses organizations that have any of the following:

- the HIPAA-ready configuration
- zero data retention
- customer-managed encryption keys
- Access Transparency
- IP allowlisting
- other special data-handling terms

If you administer one of these organizations, you shouldn't add the plugin.

**Step 3. Add the plugin.** The marketplace page for mgdb has an "Add to Claude" button, which opens in a new tab.

**Step 4. Mind the order for Claude Code.** Anyone who wants mgdb in Claude Code has to add it on claude.ai first. Adding it there comes before any use in Claude Code.

**Step 5. Plan around the limits.** mgdb is in beta, and hourly limits apply to its use.